Surveys are one of the data sources in the Analytics area of a Claude Enterprise account. A survey consists of short questions that an admin creates in Analytics. The organization's members then answer those questions inside Claude. Surveys are listed in Analytics with the dashboard, the spend report, smart reports, and Analytics chat.